A platform engineer set Claude Code on a lengthy, many-step migration and got back something that missed the point. He wants to know what to change before trying again. In "A field guide to Claude Fable 5: Finding your unknowns," dated July 6, 2026, Anthropic's Thariq Shihipar offers a diagnosis. When a long-horizon task comes back wrong, he says, it's likely the user needs to spend more time on one of two things. The first is defining their unknowns, his word for the difference between what Claude is given (prompts, skills, context) and the real codebase with its constraints. The second is creating an implementation plan that allows both the user and Claude to adapt through those unknowns. He notes that more work means more unknowns Claude might run into, each settled by Claude's best guess.